A fallback request is the re-run of a blocked Claude Fable 5.2, Fable 5.1, or Fable 5 request on another Claude model. It happens when a user is opted into automatic model switching and the conversation switches after a block. The fallback response is charged separately, at the rates of the fallback model. Anthropic provides a credit at the time of the request to compensate for the cache miss of the fallback request.